The tres-ledger-link skill, in the TRES Finance plugin for Claude Code, includes worked TRES Finance ledger URLs. Its example for failed transactions missing fiat in Q1 2026 joins `fromDate`, `toDate` and `dateType=Custom%20date` with two boolean filters. Its all-time view of two specific wallets has no dates and comma-joins the `internalAccounts` IDs.

```
https://<subdomain>.tres.finance/ledger?fromDate=2026-01-01&toDate=2026-03-31&dateType=Custom%20date&failedTransactions=true&missingFiat=true

https://<subdomain>.tres.finance/ledger?dateType=All%20time&internalAccounts=12345,67890
```